Before reacting to a bad status, a platform checks whether the customer gets zero data retention (ZDR) instead of Enterprise Frontier Safeguards (EFS); if so, the rules for stopping ZDR apply in place of the two responses below. For an EFS customer, moving traffic off EFS is the response to a `programs.efs.status` of `rejected` (the field is `Programs.Efs.Status` in C# and Go). Asking the Anthropic account team is the response when the platform left the eligibility mark in place yet a relied-on feature reads `inactive`.